videosdk-linux-gtk-quickstart is the GTK template for the Zoom Video SDK for Linux. The Zoom plugin's video-sdk/linux skill credits it with a GTKmm 3.0 native Linux GUI, SDL2 and Cairo video rendering, ALSA audio integration, device hot-swapping, separate self and remote video panels, and a chat system. It needs `libgtkmm-3.0-dev`, `libsdl2-dev`, `libasound2-dev`, `libcurl4-openssl-dev` and `cmake`, and its executable is `./SkeletonDemo`.

```bash
sudo apt install -y libgtkmm-3.0-dev libsdl2-dev libasound2-dev libcurl4-openssl-dev cmake

cd videosdk-linux-gtk-quickstart/src
mkdir build && cd build
cmake .. && make

cd ../bin && ./SkeletonDemo
```